Formatting, linting, type-checking and test runs that should follow every edit in Claude Code can be automated with hooks, which are actions triggered by tool events. The hook type recommended for all four jobs is PostToolUse. Each depends on a condition in the project: a Prettier configuration for auto-formatting, an ESLint or Ruff configuration for auto-linting, TypeScript for type-checking, and an existing tests directory for running related tests. This mapping comes from claude-automation-recommender, the skill in the claude-code-setup plugin of anthropics/claude-plugins-official.